A developer working in Claude Code may need a meeting transcript, an email, a calendar event, or details about a person or company they have dealt with before. Each of these can be looked up while the developer stays in the development workflow, according to the Claude marketplace listing for the plugin that provides the access, which is Circleback.